**Anything extra to watch for in Python if I use `BetaMessageParam` rather than the regular type?**

Already fixed my `MessageParam` calls for the Anthropic Python SDK v2.

**Answer:** Two more items, both affecting type checking only and both specific to `BetaMessageParam`. First, `clear_at` and `output_config` are keys of `BetaSystemMessageParam`, so they aren't allowed on a user or assistant message. Second, a beta system message may omit `content`, which makes pyright report `message["content"]` when the role is unknown. Either approach below satisfies it:

```python
content = message.get("content")

if message["role"] != "system":
    content = message["content"]
```

The first tolerates a missing value, and the second excludes system messages before reading.